`getDefaultRequestOptions` is the function in the `ant` CLI whose credential order REVIEW.md, in anthropics/anthropic-cli, ties to two other places. A change to that order is reported as Important unless both of these make it as well:

```
warnIfMultipleAuthSources
credWinner   (in authStatus)
```

The rule sits among the repository's own review rules for its hand-written code.